The Docker Compose `setup` service of a Claude Enterprise MCP tunnel writes its certificate authority (CA) and the proxy's server certificate to `data/`, keeping any CA it finds there. Run it from the deployment directory and paste the setup token when prompted:

```bash
(
  printf 'Setup token: '; read -rs API_TOKEN; echo
  export API_TOKEN
  docker compose run --rm -T -e API_TOKEN setup </dev/null
)
```

A successful log finishes with `init completed successfully`.